**What stays with an account after removal from a Claude Team or Enterprise organization**

A member who leaves a Claude Team or Enterprise organization can later return to much of their earlier work. The condition is specific: the person must be added back to the same organization with the same email address. When that happens, their previous chats, projects and skills are restored.

Skills show how this works. A user can upload skills to their own account, and removal from the organization doesn't delete them. Skills that the user uploaded and never shared remain on the account and stay recoverable. After the user is added back with the same email address, those skills show up again under Customize > Skills, and the user can download them from there.

The new version of projects (beta) follows the account in a similar way. These projects stay with the removed user's account, and other members of the organization can't open them during the absence. Re-adding the account brings its projects back.

Enterprise organizations have one further factor to consider. An Enterprise organization can configure custom data retention settings, and a removed user's data remains subject to whatever has been configured. Leaving the organization doesn't exempt the data from those settings. There is one exception in coverage: custom data retention doesn't extend to the memory of members who have left the organization.